**Q: Can a single Terraform config create Claude workspaces and also manage our Managed Agents resources? I was going to give everything one admin credential.**

One configuration can hold both kinds of resource, but with the Anthropic Terraform provider on the Claude API you should split the access across two `provider "anthropic"` blocks, each limited to what it needs. The first is the default block, which has no alias and runs on a workspace credential. It handles the Managed Agents resources. The second has an alias and names an organization-level profile, and organization resources such as `anthropic_workspace` point at it. One limit applies: the workspace that the default block's credential acts in has to exist before you plan, so a workspace that Terraform itself creates needs two separate configurations.